Tom, a student, spent ten minutes writing Claude Code a detailed description of his thesis project's broken test suite. The turn ended with `API Error: No response from API`, and he starts scrolling up to copy the whole prompt.

He can skip the copying. The error means that a streaming request and its retry both got no response headers in time, and the first remedy is to send the message again. His original message is still in the conversation, so two words do the job:

```text
try again
```

This works in the Claude Code CLI, the Desktop app and cloud sessions, since all three wrap the same CLI. Should the error come back repeatedly, Tom should treat it as a network or proxy problem rather than keep resending.